**Q: I just installed the commerce-builder plugin for Claude Code. I have to type the slash commands myself for anything to happen, right?**

No. In commerce-builder, the plugin from Anthropic's anthropics/commerce-agents repository, skills and commands alike load when a conversation matches their description. Typing a command such as `/scaffold-commerce-agent` also works, but it is only one of the two ways a command gets loaded. While the commands run, they read the reference repo, which can be the current checkout, a local clone, or a fresh one. The plugin runs no code of its own.